After a merger, Amara manages developers who reach Claude Code through three different clouds. She has started drafting three separate policies to keep people from running their own plugin code, one for each cloud.

One policy is enough if she delivers it as a file or through MDM. The `allowManagedModsOnly` option in Claude Code managed settings makes the built-in guard refuse user-installed mods, which are plugins that run code inside Claude Code. Delivered by either of those two routes, it behaves identically on Amazon Bedrock, Google Cloud's Agent Platform, and Microsoft Foundry:

```json
{
  "pluginConfigs": {
    "cc-plugin-sec-default@builtin": {
      "options": {
        "allowManagedModsOnly": true
      }
    }
  }
}
```

That guarantee is tied to file and MDM delivery. If Amara wants to use the claude.ai admin console instead, she needs to check platform availability for that route separately.